Every Monday morning, a threat-intelligence team's report generator bumps against its usage ceiling on Claude Mythos 5.1. The organization is verified for Claude Mythos 5.2, so an engineer proposes spilling the overflow onto the newer model to gain headroom.

That plan adds no capacity. Claude Mythos 5.2 shares one combined rate limit with Claude Mythos 5.1 and Claude Mythos 5, so requests to `claude-mythos-5-2` draw on the same allowance the Monday jobs have already used.

The Fable models are grouped differently. Claude Fable 5.1 and Claude Fable 5 share a combined limit, while Claude Fable 5.2 has its own, separate rate limit. Because Claude Fable 5.2 has the same capabilities as Claude Mythos 5.2, the engineer can consider `claude-fable-5-2` for the overflow, where traffic counts against that model's separate limit.